"In the library, not in this register" is an optional list on the Quality Register, the nonconformance dashboard of the Claude for Manufacturing plugin. When the plant's M365 (Microsoft 365) quality library is readable in the current run, the plugin permits a read-only check against it. Any nonconformance reports (NCRs) found in the library but absent from the register may then be shown under that heading, separate from the register's own rows. The check writes nothing to the library.